Grace is updating a desktop automation service for a logistics firm. She plans to swap one type string for a newer one and leave the old screen number and close-up settings where they are.

That shortcut does not match the shape of the computer toolset in Claude's beta Messages API. An entry with `type: "computer_toolset_20260801"`, which declares the computer tool family, has just three fields: `type`, `configs` and `cache_control`. The options `display_number` and `enable_zoom` belong to the single computer tool, such as `computer_20251124`, and are not fields of a toolset entry. Her old JSON definition was:

```json
{
  "type": "computer_20251124",
  "name": "computer",
  "display_width_px": 1280,
  "display_height_px": 720,
  "display_number": 0,
  "enable_zoom": true
}
```

The toolset entry that she writes in its place drops everything outside those three fields:

```json
{"type": "computer_toolset_20260801"}
```

Both `configs` and `cache_control` are optional, so `type` alone is enough.